`_tool_result_block` is the part of Anthropic's computer-use-best-practices demo (anthropics/claude-quickstarts) that stamps `toolset_name` onto results. The `computer_toolset_20260801` toolset requires each member's `tool_result` to carry the same `toolset_name` as its `tool_use`, which for computer members is `toolset_name: "computer"`. Results for ordinary tools must not carry it. The stamp is also applied to the `[interrupted by user]` results that a Ctrl-C fills in.